**Claude Opus 5 and Claude Sonnet 5: prices set in summer 2026**

Claude Opus 5 and Claude Sonnet 5 both had their prices fixed within about two and a half weeks. Claude Opus 5 launched on July 24, 2026, at $5 / $25 USD per MTok (million tokens), the rate already charged for Claude Opus 4.8. On August 10, 2026, Anthropic turned the introductory $2 / $10 USD per MTok of Claude Sonnet 5 into its standard price and stated that the increase to $3 / $15, scheduled for September 1, 2026, would not occur.